With the agent defined, a container template ready and credentials stored, the developer of a laundromat machine-status app has every piece for a first GitHub job but no clear picture of how they join.

They join in the session. In the Python SDK for Claude Managed Agents, a GitHub task passes four arguments to `client.beta.sessions.create`:

```python
import os

session = client.beta.sessions.create(
    agent=agent.id,
    environment_id=env_id,
    vault_ids=[vault_id],
    resources=[{
        "type": "github_repository",
        "url": "https://github.com/owner/repo",
        "authorization_token": os.environ["GITHUB_TOKEN"],
    }],
)
```

`agent` receives `agent.id` from the object that `client.beta.agents.create` returned. `environment_id` names the environment, a reusable container configuration that every session requires. `vault_ids` is a list even with one vault, which here holds the GitHub MCP OAuth credential. `resources` is also a list, with one entry per repository, and those repositories stay attached for the session's lifetime.